"Control" has a specific meaning in the Individual Contributor License Agreement v2.2 for Anthropic's k12-teacher-skills project, where it decides which legal entities count as a single Contributor. The term means (i) the power, direct or indirect, to cause the direction or management of an entity, whether by contract or otherwise, or (ii) ownership of fifty percent (50%) or more of the outstanding shares, or (iii) beneficial ownership of the entity.